**Recovering Claude's output when no result event exists**

An execution log without a `result` event can still yield Claude's output through its assistant messages. The loop below moves from the newest event to the oldest in `executionLog` (the parsed log), joins an assistant message's text blocks, and stops at the first message that produces text. It runs only if an earlier backward scan for the last `result` event left `review` empty. Both passes belong to the example script in the Claude Code Base Action's PR code review workflow.

```js
if (!review) {
  for (let i = executionLog.length - 1; i >= 0; i--) {
    const entry = executionLog[i];
    if (entry?.type !== 'assistant' || !Array.isArray(entry.message?.content)) {
      continue;
    }

    review = entry.message.content
      .filter((block) => block?.type === 'text' && typeof block.text === 'string')
      .map((block) => block.text)
      .join('\n');

    if (review) {
      break;
    }
  }
}
```